`tunnel-connect-$(date +%Y%m%d%H%M)` is the timestamped name given to the new Secret that stores a connect token on a Helm install of a Claude Enterprise MCP tunnel. It's needed during an ID correction when the install's token isn't on the correct tunnel's page. First record the old Secret's name from `tunnel.connectTokenSecret`, then run:

```bash
(
  printf 'Connect token: '; read -rs TOKEN; echo
  [ -n "$TOKEN" ] && printf %s "$TOKEN" |
    kubectl -n mcp-tunnel create secret generic "tunnel-connect-$(date +%Y%m%d%H%M)" \
      --from-file=connect-token=/dev/stdin
)
```

Set `tunnel.connectTokenSecret` to the name that `kubectl` prints. An install with another install name uses it in place of `mcp-tunnel`.